The landing page works, but a product designer finds it bland, and a yes-or-no review gives her no way to say so. She looks through anthropics/cwc-long-running-agents for a file that grades taste and finds none.

The omission is deliberate. The repository ships three primitives for its quality loop and names a fourth core piece, a rubric for subjective work, which it does not include because such a rubric is project-specific. She has to write her own and add it to the evaluator, the separate subagent that reviews the builder's work.

The README's "Grading rubrics" pattern describes the approach. Instead of binary pass/fail, the evaluator is given scoring principles (functionality, design, craft, originality) together with few-shot examples. As references, the README points to the `frontend-design` plugin and to Anthropic's article "Harness Design for Long-Running Application Development."